**Q: First time using this part of the Claude API. After I approve a spend limit increase request, what do I get back, and how do I know it worked?**

A successful call to Approve Spend Limit Increase Request returns HTTP 200 and the updated request object. Its `type` is `"spend_limit_increase_request"` and its `status` is `"approved"`, which confirms the request is no longer pending.

The object also carries `id`, `actor` (who submitted the request), `created_at`, `period`, `resolution` (how it was resolved), `resolved_at` and `resolved_by` (who approved or denied it). Two larger fields describe the limit itself: `spend_limit` is the configured cap on metered spend for one scope and period, and `spend_summary` is the member's effective-limit report row. The fields `resolution`, `resolved_at`, `resolved_by`, `spend_limit` and `spend_summary` are typed as nullable.